# Lifecycle hooks in Claude Code self-hosted environments

A self-hosted environment (public beta on Team and Enterprise plans) executes Claude Code cloud sessions with a runner process that you deploy on a Linux or macOS host. Unconfigured, the runner clones the session's repository, spawns Claude Code, and cleans up. A *lifecycle hook* is a script of yours that replaces one stage of this per-session pipeline.

The runner learns where the hooks are from `--hooks-dir <path>` or from the `SELF_HOSTED_RUNNER_HOOKS_DIR` environment variable. In that directory it searches for executable files with well-known names. A hook that is missing falls through to the built-in behavior, so the directory needs to hold only the stages you want to change.

The name invites confusion with Claude Code hooks, which are a different feature. Claude Code hooks run inside the session. Lifecycle hooks run on the runner, around the session.

That position has a security consequence. Lifecycle hooks execute with the runner's own privileges, and session child processes share the runner's UID. To keep session code from modifying a hook, mount the hooks directory read-only or bake it into the image.

The `checkout` hook illustrates the pattern. It takes the place of the runner's built-in clone and fetch, and it runs once for each repository every time the runner starts a session. Resumed and requeued sessions count as starts, so the hook runs again for them. Three typical uses are cloning from a read-through mirror reached over HTTPS or SSH, seeding a working tree from an archive, and applying per-session git authentication.